Before messaging the organization's Owner, a developer at a solar installer drafts a handover note for the site-survey MCP server, which Claude Enterprise reaches over an MCP tunnel. The connector will use **Tunnel OAuth configuration**, a setting that keeps the OAuth URLs on the connector itself.

The note needs four things. The first is the connector URL, made of the MCP server's tunnel hostname plus its path, such as `https://docs.abc123.tunnel.anthropic.com/mcp`. The others are the authentication settings to choose, any OAuth client ID, and the collected endpoint values.

Proofreading the note matters, because the values are fixed once the Owner adds the connector. The only way to correct one is to remove the connector and add it again, and after a removal every member has to connect again.